Knowing which commit an Anthropic plugin marketplace last read from its repository does not show that the commit's content was accepted, because the commit is recorded either way. Synchronization attempts ending in `failed_transient` or `failed_auth` do not change the recorded commit. Null appears before any attempt has read the repository and for marketplaces that have no repository synchronization. In the Anthropic Terraform provider the commit is the `last_sync_read_sha` attribute of the `anthropic_beta_plugin_marketplace` data source.

```hcl
data "anthropic_beta_plugin_marketplace" "repo" {
  marketplace_id = "marketplace_..."
}

output "last_sha" {
  value = data.anthropic_beta_plugin_marketplace.repo.last_sync_read_sha
}
```